**Q: I avoid /clear in Claude Code because I assume it wipes my CLAUDE.md instructions along with everything else. Does it?**

It does not. The `/clear` command resets the context window and removes accumulated history, but it preserves the CLAUDE.md configuration, meaning the project context file that Claude Code loads into conversations. Anthropic's CLAUDE.md guide (November 25, 2025) compares it to closing one work session and opening another.

The guide recommends running `/clear` between distinct tasks. In its example, a developer finishes debugging authentication and moves on to implementing a new API endpoint. At that point the authentication details no longer matter and distract from the new work, so the guide says to clear the context.